**Capturing HD video in the Zoom Video SDK**

Capturing 720p or 1080p in the Zoom Video SDK is a matter of options passed when video starts. The `hd` flag turns on 720p, while the `fullHd` flag turns on 1080p only where that resolution is supported. A capture size of 1280 by 720 goes in `captureWidth` and `captureHeight`. In the HD Video Resolution guide of the partner-built Zoom plugin (Anthropic's knowledge-work-plugins repository), these options are passed to `stream.startVideo`.

```javascript
await stream.startVideo({ hd: true, fullHd: true, captureWidth: 1280, captureHeight: 720 });
```